The dpa-review skill in the privacy-legal plugin (Anthropic's claude-for-legal repository) lists four requirements for a Data Processing Agreement that touches financial account data or consumers' "nonpublic personal information" (NPI) under GLBA / Reg P. First, an NPI-sharing restriction consistent with 15 U.S.C. § 6802(a)-(c) and Reg P, meaning no sharing for marketing to non-affiliated third parties without opt-out / opt-in. Second, safeguards language aligned with the Safeguards Rule (16 C.F.R. Part 314). Third, incident notification that reaches FTC/OCC timing where applicable. Fourth, a clean carve-out so a CCPA § 1798.145(e) exemption doesn't accidentally waive GLBA-level obligations.